An import job at a lab-inventory company rejects every Claude usage record that has an empty field, and it has now rejected the whole file.

Empty fields are normal in the Usage and Cost Analytics API (beta, header `anthropic-beta: analytics-usage-cost-2026-08-24`). Each row's `group` object carries all dimensions, and a `null` there has three possible causes:

1. The request didn't list the dimension in `group_by[]`. A query grouped by `model` alone returns `workspace_id: null`.
2. The dimension was grouped, but this row has no value for it. Code execution usage has no `model`, for example.
3. The dimension doesn't apply to the organization. `slack_channel_id` belongs to Claude Enterprise organizations, so it is `null` on every row for a Claude Console organization.

The import job should read only the dimensions that the request grouped by, and it should accept `null` in those too, since such rows hold real usage.